**`content_block_start`, `content_block_delta` and `content_block_stop`**

These three event types handle content blocks in a streaming response from the Claude Messages API. `content_block_start` carries a `content_block` and an `index`. `content_block_delta` carries a `delta` and an `index`. `content_block_stop` has only an `index` in addition to its `type`. In all three, `index` is a number. A stop event looks like this:

```json
{"type": "content_block_stop", "index": 0}
```